**Zoom Phone Appliance (ZPA) endpoints**

Zoom Phone Appliance, abbreviated ZPA, has five endpoints under `/devices/zpa/` in the Devices tag of the Zoom Meetings API, according to the partner-built Zoom plugin's reference (anthropics/knowledge-work-plugins). In the order shown, they assign a device to a user or common area, get ZPA settings by user ID, upgrade ZPA firmware or app, delete a ZPA device by vendor and MAC address, and get ZPA version info.

```
POST    /devices/zpa/assignment
GET     /devices/zpa/settings
POST    /devices/zpa/upgrade
DELETE  /devices/zpa/vendors/{vendor}/mac_addresses/{macAddress}
GET     /devices/zpa/zdm_groups/{zdmGroupId}/versions
```